Unwrap, a customer feedback plugin in the Claude marketplace, names planning documents as a use for the feedback that it searches and analyzes. According to its listing, users can take their customers' feedback and build data-backed roadmaps, PRDs (product requirements documents) and more. Roadmaps and PRDs are the two outputs that the listing mentions by name.